The Office Agent and Cowork objects on a user-activity record belong to a group that the Claude Enterprise Analytics API calls per-product metric objects, and every record includes them. When an organization has no usage of a product, its object holds zero counts and is not `null`. Chat and Cowork unified, which brings Cowork's features into claude.ai chat, is the one exception: a deployment that does not offer it leaves its fields out of the response.